**Can someone share actual wording for making Claude Sonnet 5 pitch design ideas before it writes any frontend code?**

This prompt does it:

```text
Before building, propose 4 distinct visual directions tailored to this brief (each as: bg hex / accent hex / typeface, plus a one-line rationale). Ask the user to pick one, then implement only that direction.
```

It requests four directions that fit your particular brief. Each one arrives in a compact format: a background color in hex, an accent color in hex, a typeface, and a single line of reasoning. Claude Sonnet 5 is then told to let the user select, and to build nothing except the selected direction.

Two things come out of this pattern. It breaks the default visual style that Claude Sonnet 5 might otherwise settle into on open-ended briefs, and it hands the design decision to the user.